The feature-dev plugin for Claude Code can also be used for learning, according to a tip in its README in Anthropic's claude-plugins-official repository. The reason given is that the exploration phase of the `/feature-dev` workflow teaches users about their own codebase. That phase is Phase 2, Codebase Exploration, in which 2-3 `code-explorer` agents run in parallel and return analyses with key files to read.